Suppose a Java service needs to record which HTTP status and headers came back from a Claude API request. The Anthropic Java SDK returns those details, along with the raw response body, in an `HttpResponseFor` object from the `com.anthropic.core.http` package, where `Headers` also lives. Getting that object takes one extra call placed before the HTTP method call, and it works for any such call. That call is `withRawResponse()`:

```java
AnthropicClient client = AnthropicOkHttpClient.fromEnv();

MessageCreateParams params = MessageCreateParams.builder()
    .maxTokens(1024L)
    .addUserMessage("Hello, Claude")
    .model(Model.CLAUDE_OPUS_5_6)
    .build();

HttpResponseFor<Message> message = client.messages().withRawResponse().create(params);
int statusCode = message.statusCode();
Headers headers = message.headers();
```